A team lead named Hannah wants a script to put a daily check-in on Zoom. She already knows which address to call, but she is unsure what the request should contain to describe the meeting.

The create-meeting example in the `build-zoom-rest-api-app` skill, part of the Zoom plugin in Anthropic's knowledge-work-plugins repository, sends this JSON body to the Zoom REST API:

```json
{
  "topic": "Team Standup",
  "type": 2,
  "start_time": "2025-03-15T10:00:00Z",
  "duration": 30,
  "settings": {
    "join_before_host": false,
    "waiting_room": true
  }
}
```

Four plain fields sit at the top level: `topic`, `type`, `start_time` and `duration`. The start time is a timestamp in the form `2025-03-15T10:00:00Z`. The two options `join_before_host` and `waiting_room` are nested inside a `settings` object, not placed beside the others. Hannah keeps this shape and changes the topic and start time to suit her team.